Customized proposals and client-ready reports showing clear reasoning, backtested performance and risk scenarios are the outputs of one advisory design from Anthropic. Three inputs feed the Claude agents that produce them: client data held in CRM systems, macroeconomic indicators, and market feeds delivered via AWS Data Exchange. In Anthropic's financial services guide to building autonomous AI agents, this appears as personalized investment strategies, part of the portfolio optimization and advisory use case.